A `cowork_remote` transcript from the Compliance API (Claude Enterprise only) is an incomplete record of a chat in the unified Claude experience that continued in that cloud session. User messages in the remote session leave out attached files and long pasted text, and they usually give no indication that such material exists. The chat record, retrieved through the chat endpoints (Get chat messages), lists those items in `files`.